**Q: For Outcomes in Claude Managed Agents, I just paste my task description in as the rubric. That should be enough, shouldn't it?**

No. The rubric, which the grader agent reads while the writer agent reads the task description, should always be more specific than the task, and each criterion should be checkable. In the Claude Cookbook Outcomes guide (May 3, 2026), built on the Managed Agents beta, the task for an EV fast-charging brief says only "named-operator economics." The rubric pins that down to a GAAP net loss from a 10-K or 10-Q, cited to the filing on sec.gov. Every place where the rubric adds detail that the task lacked is a check the grader can actually run.